**I heard k-ID's neimo. plugin for Claude only covers a handful of markets and doesn't point to the actual law. Is that right?**

No, its listing in the Claude marketplace says otherwise on both points. The tagline for neimo., k-ID's regulatory research assistant for children's digital safety, reads: "Answer any kids' privacy or age-assurance question for 200+ markets, with the law cited." The stated coverage is therefore 200+ markets, and the stated format is an answer that cites the law behind it. The two question types named in that tagline are kids' privacy and age assurance. These claims are the ones made in the listing itself.